# `bundle_id` in Create Bundle Domain

`bundle_id` is the path parameter of the beta Claude API's Create Bundle Domain endpoint, `POST /v1/organizations/claude_tag/bundles/{bundle_id}/domains`. It is a string that identifies the Claude Tag Bundle receiving the new network rule, and it starts with `capp_`. The rule that the endpoint creates, called a Bundle Domain, gets a separate identifier that begins with `apr_` and is returned in the `id` field.

```json
{
  "id": "apr_01SvpyRQK3nN6eH9uhRA7n1q",
  "bundle_id": "capp_011CZkZjLP1cWxj5EtMmdgbq"
}
```

These two fields are an excerpt of a successful response.